**Q: Path for streaming a thread's events, Managed Agents on Bedrock?**

Use Stream Session Thread Events in Anthropic's beta Managed Agents API for Amazon Bedrock. It is a GET request that streams the thread's events:

```
GET /anthropic/v1/sessions/{session_id}/threads/{thread_id}/stream
```

The `stream` segment comes directly after `{thread_id}`. Its sibling, List Session Thread Events, ends in `/events` at the same position and lists the thread's events instead of streaming them. Your stream consumer needs to accept two event types for built-in tool output, because the result of a built-in tool call can come through as a `user.tool_result` event or as an `agent.tool_result` event.